**Our Slack channel has its own Bundle in claude.ai, but it never appears when I list Bundles through the API. Is this a bug?**

That behavior is expected. Claude Tag manages certain Bundles for itself, and the Claude Tag API, a beta for Claude Enterprise organizations only, leaves them out of its list. Requesting one directly doesn't work either; the response is `404`.

A channel's own Bundle is an example of this kind. Claude Tag creates it for the channel, and people edit it in claude.ai. So a `404` here doesn't have to mean that the Bundle is gone. Make the change in claude.ai, and don't count on an API listing to include these managed Bundles.